**Automatic paid status after a bank transfer**

Paid status on a Claude API invoice settled by bank transfer is set automatically once the full invoice amount has been received. Processing can take around five business days. The condition is the full amount: a payment that is short isn't applied, and the invoice stays past due until the remainder arrives.